`client.beta.sessions.events.send` posts events into a Claude Managed Agents (beta) session. Its arguments are the session ID and a list of events, passed as `events=[...]` in Python and `{ events: [...] }` in TypeScript. A `user.message` delivers the task and a `user.custom_tool_result` delivers a custom tool's answer, and each has `content` as a list of blocks. This Python call answers the tool call in `event` with the text in `result`:

```python
client.beta.sessions.events.send(
    session.id,
    events=[{
        "type": "user.custom_tool_result",
        "custom_tool_use_id": event.id,
        "content": [{"type": "text", "text": result}],
    }],
)
```